**My config-sync tool pushes settings to our Claude API organization webhook endpoints. Which fields can it change, and does the event list merge with what's there?**

An update, `POST /v1/organizations/webhooks/{webhook_endpoint_id}` in the Admin API, can change `url`, `name`, `description`, `enabled_events`, and `state`. The feature is in beta, so send the `anthropic-beta: webhooks-2026-10-07` header.

Nothing is merged. `enabled_events`, the list of event types the endpoint receives, is replaced in full by whatever list you send. After this update body, the endpoint receives exactly two event types, whatever it received before:

```json
{
  "enabled_events": ["external_key.failed", "external_key.recovered"]
}
```

An empty list is the exception: it leaves the endpoint's current event types untouched. If your tool means "no events," have it send `"state": "disabled"` or delete the endpoint.